With a file called `ca.pem` in her working directory, an engineer at a greenhouse-monitoring startup needs the agent server to accept the company's internal mail server. The file holds the certificate authority that signed the mail server's certificate. Self-hosted Claude Managed Agents runs on Kubernetes, and `server.trustedCA.configMapName` has never been set.

She stores the file in a new ConfigMap, a Kubernetes object that holds configuration data:

```bash
kubectl -n cma-server create configmap cma-trusted-ca --from-file=ca.pem
```

Then she sets `server.trustedCA.configMapName` to `cma-trusted-ca` and restarts the server, aware that a restart fails any check that is running.

This route applies only while that value is unset. Had it already named a ConfigMap, she would add the certificate to that ConfigMap's `ca.pem`, because other connections can use it.